A developer allows `api.anthropic.com` for an agent's sandbox, expects every Claude API request from it to pass, and still sees some rejected. Network access and API acceptance are separate matters in Claude Managed Agents (beta). The restrictions on cloud sandboxes with `limited` networking take hold in exactly this case: sandbox code can reach `api.anthropic.com`, and it calls the Claude API. The setting that grants the access is `allowed_hosts`, spelled `allowedHosts` in the Java and PHP SDKs and `AllowedHosts` in the C# and Go SDKs.